**Releasing the desktop however the loop ends**

Whether a `claude-opus-5-6` desktop run finishes or throws, the driver needs closing. In Anthropic's TypeScript SDK, build the loop with `client.beta.messages.toolRunner`, passing the driver instance in `tools`, and consume it using `for await (const message of runner)` within a `try`. The `finally` block calls `await desktop.close()`. To be sure no tool call still holds the desktop, your subclass of the beta `BetaAbstractComputerToolset20260801` class awaits the base `super.close()` first and only then shuts its own `display` wrapper.

```typescript
override async close(): Promise<void> {
  await super.close();
  await this.display.close();
}
```